**`/mcp` for checking a plugin's MCP server in Claude Code**

`/mcp` is a command typed inside a Claude Code session that shows the status of MCP (Model Context Protocol) servers, including a server bundled in a plugin. A healthy server is listed as connected. Run it first when a plugin's server is configured but never connects.

```text
/mcp
```

The error that the server printed while starting is in the debug log, which you get by running `claude --debug`.